**Q: In my agent's logs, Claude asked for a file read and a full build in the same turn. The read finished instantly, yet Claude saw nothing until the build ended minutes later. Is my code broken? This is the Messages API.**

Your code is behaving as ordinary tool results do: Claude gets none of a turn's results until the slowest call has returned, so the file contents sat behind the build.

Async tools on the Claude Messages API remove that delay. Answer the build call at once with a `tool_result` whose `status` is `"running"`, and Claude keeps working with the file contents while the build runs. Send a second `tool_result` for the build call when it completes. You also need the wait tool, `{ "type": "wait_20261101", "name": "wait" }`, declared in `tools`.